**Creating the first entry for a reply that has only been announced**

Before any text arrives, a Python client previewing Claude Managed Agents (beta) output learns that an event is coming and reserves a slot for it. Nothing has accumulated at that moment, so the accumulator helper gets `None` in its first position. A non-`None` result is filed under the announced ID, which sits in the nested `event` object next to the previewed type (`event.event.type`). The announcement itself is `event_start`, and a connection emits at most one per event ID.

```python
if event.type == "event_start":
    snapshot = accumulate_managed_agents_event(None, event)
    if snapshot is not None:
        previews[event.event.id] = snapshot
```